**Which endpoint do I call to have the API clear old tool results? Is there a separate one?**

You use the Messages API. The feature is called context editing, and the applicable endpoint is `/v1/messages` with `context_management`. Edits are applied on the server before the prompt reaches Claude. Two strategies exist, each configurable independently: `clear_tool_uses_20250919` for tool result clearing, which is the one you're after, and `clear_thinking_20251015` for clearing thinking blocks from earlier turns. Because context editing is in beta on every model, the request must also carry the beta header `context-management-2025-06-27`.